**Q: Is it true that words like "notably" and "importantly" are off-limits in clinical-trial-forecast reports?**

That is true. The report style guide of the clinical-trial-forecast skill, in Anthropic's anthropics/life-sciences repository, bans filler adverbs and names "notably", "critically" and "importantly" as examples. Rhetorical questions are banned too. The guide asks for one idea per sentence, verbs in place of nominalisations (actions turned into nouns), and active voice with a named actor, as in "the sponsor registered" or "we estimate".

Risks get the same concrete treatment. An issue is stated the way it bites, not as an abstract category. The guide's test for every risk is whether the reader can say in one sentence what would go wrong in the trial.